Corporate events and company details have their own set of tools in one Claude marketplace connector. On the event side are `get_earnings`, `get_dividends`, `get_splits` and `get_ipo_calendar`. On the company side are `get_company_info`, `get_company_news`, `get_financials`, `get_statistics`, `get_analyst_data` and `get_regulatory_data`. All ten are part of Twelve Data, the financial market data connector for Claude.